**The `ServerHandler` trait in `rmcp`**

`ServerHandler` is the trait that a Rust Model Context Protocol (MCP) server built on the `rmcp` crate implements to declare its name, version and capabilities. Its `get_info` method returns a `ServerConfig`. The weather server in the MCP tutorial (revision 2026-07-28) starts from `ServerConfig::default()`, sets `server_info` to "weather" version "1.0.0", and enables tools. The `#[tool_handler]` attribute on the block references the `tool_router` field of the `Weather` struct:

```rust
#[tool_handler(router = self.tool_router)]
impl ServerHandler for Weather {
    fn get_info(&self) -> ServerConfig {
        let mut info = ServerConfig::default();
        info.server_info = Implementation::new("weather", "1.0.0");
        info.capabilities = ServerCapabilities::builder().enable_tools().build();
        info
    }
}
```